**What do I add so Claude Fable 5.2 announces its plan first and sums up at the end? And is it free?**

Put this in the system prompt of new conversations:

```text
Before you start, say in a line what you're about to do; brief updates while you work help the user follow along. Close with a short recap that stands on its own (what you found, what you did, and what's next), so a reader who only sees the last message has the full picture.
```

It has a cost: output tokens per task rose by roughly 20 percent in Anthropic's coding tasks. In return, Claude Fable 5.2 wrote a message before its first tool call in every run. Use it where a human is directly in the loop.